**Making SSH and WSL transcripts expire**

Transcripts on SSH hosts and in WSL distributions stay at any age by default, even after Claude Desktop on third-party (3P) deletes the matching Code sessions. Limiting their age is done in Claude Code's settings, separately on every host and every distribution. Managed settings carry a risk here: newly created ones can displace the policy that Claude Desktop supplies, sandbox included, which is why Anthropic's procedure for adding a managed settings key should be followed. The key to use is `cleanupPeriodDays` in managed settings, or `desktopSessionCleanupPeriodDays` in either user or managed settings.